**We're a Console organization. Which role names can I filter our invite list by?**

Five values are accepted for Console and API organizations in the `roles[]` filter of the Claude API's List Invites endpoint (`GET /v1/organizations/invites`):

- `user`
- `developer`
- `billing`
- `admin`
- `claude_code_user`

To list only the invites with the `claude_code_user` role, for example:

```bash
curl -g "https://api.anthropic.com/v1/organizations/invites?roles[]=claude_code_user" \
    -H 'anthropic-version: 2026-10-21' \
    -H "Authorization: Bearer $ANTHROPIC_API_KEY"
```

The list is specific to your organization type. Values such as `owner` and `membership_admin` belong to the set for Claude Enterprise organizations, and `user` is the only value that appears in both sets. You can repeat `roles[]` to match several roles at once.